End-customer ZDR is zero data retention (ZDR) that a company building on Claude provides to its own customers, who are called end customers. Only some companies can provide it, and only on certain models. In promptable offerings, the company has two obligations: it must accept terms, and it must check which of its end customers are eligible. A product whose users can't direct or prompt the model is a different case, and its company should begin by checking whether the terms are needed at all.